**Quick check: the assistant-ui components bundled in the Claude Managed Agents assistant-ui quickstart are MIT, right? Who holds the copyright?**

Yes, they are distributed under the MIT license, and the copyright line names AgentbaseAI Inc. The quickstart's `components/NOTICE.md`, under `managed-agents/assistant-ui` in anthropics/claude-quickstarts, reproduces the license in full, beginning:

```
MIT License

Copyright (c) 2025 AgentbaseAI Inc.
```

This license applies to the third-party components that were copied in from assistant-ui: `components/assistant-ui/`, `components/ui/`, `components/icons/`, `hooks/` and `lib/utils.ts`. The quickstart's own code is handled separately and follows the license at the repository root.